**Message threads on the Claude Messages API (beta)**

A message thread is a beta feature of the Claude Messages API that keeps a conversation on the server for a short time. Once the API holds the conversation, each later request carries only the new messages. The whole feature is one request field, `thread`, added to the ordinary `POST /v1/messages` call. The first request of a thread includes it like this:

```json
"thread": {"type": "create"}
```

What comes back is the usual message response.